**What's the logic behind cache markers and lazily loaded tools being exempt when the Claude API validates old thinking? It seems arbitrary.**

Both exemptions share one reason: neither item is in Claude's context. The prefix check, which runs on models with preserved thinking such as Claude Opus 5.5, tests whether `system`, `tools`, or earlier messages changed since a thinking block was produced. A `cache_control` marker tells the API where to cache and isn't content that Claude reads, so it is disregarded. A tool defined with `defer_loading: true` stays outside Claude's context until something refers to it, so it is disregarded too.

The second exemption is conditional. It lasts only while nothing has referred to that deferred tool. After something does refer to it, the tool is in Claude's context and the exemption no longer covers it.